**First time creating an environment for Claude Managed Agents. What goes in the request, and what's mandatory?**

In the Managed Agents beta, an environment is the resource a session points to with `environment_id`. Its creation body has a required `name`, an optional `description`, a `metadata` object of key-value pairs and a `config` object.

Inside `config`, `type` is either `cloud` or `self_hosted`. The `networking` object has a `type` of `unrestricted` or `limited`, and `packages` is an object as well.

```json
{
  "name": "review-env",
  "description": "Environment for code reviews",
  "config": {
    "type": "cloud",
    "networking": { "type": "unrestricted" },
    "packages": { }
  },
  "metadata": { "key": "value" }
}
```

`networking` is a union type, so check the SDK types for the full shape of the variant you choose.